**Reviewing a pull request that saves Claude's generated files. It names each one after the file's own name. Approve or push back?**

Push back on the naming. With the Claude Files API in the Anthropic Ruby SDK, your code should choose the destination path itself and not adopt the file's own name. The save step downloads by ID, reads the result and writes it in binary mode:

```ruby
path = "exports/weekly-summary.out"
File.binwrite(path, client.files.download(file_id).read)
```

`file_id` identifies the file that Claude generated. While you are in the diff, confirm that it calls `.read` on the download and uses `File.binwrite` for the write. No beta header belongs in this code, because the Files API is out of beta and is reached through `client.files` on SDK 1.64.0 or later.